Elif builds a Claude Code mod, an add-on that draws its own pane, for browsing design mockups. Her list runs past the pane's bottom edge, file paths appear as plain text, and each thumbnail needs a separate button beside it.

Claude Code 2.1.337 (December 4, 2026) added five features for mods:

- `overflowY="scroll"` for a mod's pane.
- Unbound chords in `ui.key`.
- A spinner for a running `Progress`.
- Clickable file paths in a mod's Markdown.
- Picture cards: in the terminal, a `Button` can hold `Box` and `Image` elements as one control.

Elif sets `overflowY="scroll"` on the pane so that the list scrolls. She writes the paths in Markdown so that users can click them. For the terminal, she places each thumbnail's `Image` and a `Box` inside a single `Button`, which turns the pair into one picture card.